**One user request fans out into dozens of actions, sometimes across multiple agents, and I lose the thread. How do I follow it?**

Anthropic's guide "Zero Trust for AI agents" handles this in stages. At the Foundation tier, you generate a unique identifier for each user request, propagate that request ID through every resulting agent action, and make logs filterable by request chain. For multi-agent workflows, the Enterprise tier adds distributed tracing: cross-agent tracing implemented with OpenTelemetry or a similar standard. Those traces capture timing and dependency information, and request flows are visualized across agent boundaries. Both stages serve traceability, which links agent actions back to their triggering events.